Is a doctor-booking service inside a chat big enough to be worth trying? Wendell, a retired machinist who needs a specialist and holds an insurance plan few of his friends have heard of, asks himself that before adding anything to Claude. Zocdoc's listing in the Claude marketplace gives the size of its coverage in three figures: 250,000+ doctors, 200+ specialties, and 20,000 insurance plans. These numbers are Zocdoc's own claim, and the listing ties them to finding the right care and getting seen sooner. They describe overall scale, so the way for Wendell to learn about his own case is to use the Zocdoc plugin: he shares what he is looking for in Claude and explores the in-network doctors who accept new patients.